**Q: Budgeting for refusal retries. I'm counting one prompt-cache write on the first Claude model and a second on the backup model. Is that math right?**

With fallback credit, drop the second write. Here's the situation it covers: safety classifiers on some Claude models can refuse a request, and you then retry that request on another model. If the conversation uses prompt caching, writing its prefix to the cache has a price, and a switch of models would seem to mean paying it again.

Fallback credit changes how the retry is billed. Claude Platform charges it as if the conversation had been on the new model from the start, so the prompt-cache write isn't paid twice. The credit is tied to retries of refused requests on another model.